**Q: Shortest possible version, please: what does Zero Trust mean for an AI agent?**

Anthropic's guide "Zero Trust for AI Agents" condenses it into three actions. The first is to verify every agent action. The second is to grant the minimum necessary permissions. The third is to contain damage when compromise occurs. In the guide's own wording: "Verify every agent action, grant minimum necessary permissions, contain damage when compromise occurs." The third item says "when", so the summary plans for a compromise happening and asks for containment alongside verification and limited permissions.